**Briefing: what an Anthropic field marketer concluded from automating a sales report**

**Who and when.** Adam Ward of Anthropic's marketing team published an account on August 24, 2026 of a Claude Code project: a weekly digest, delivered in Slack each Monday, that tells each sales rep which marketing events and content suit their accounts.

**Result, according to Ward.** Claude took over a manual process that had cost him hours every Sunday. He considers the time saved the smaller benefit. In his view the team's output became more personal, more useful and more measurable, and he calls that gain much better than time.

**His advice for newcomers.** Ward offered four best practices based on his own experience with Claude Code:

- Start small, with something you already do manually.
- Write instructions in plain language and version each document.
- Pilot with a small, committed group.
- Use feedback to improve the prompt, folding in each correction as an explicit rule.

**If the project seems too large.** Ward anticipates that even a familiar manual task can feel too big to hand over. For that situation he advises using Claude as a thought partner to break the problem into steps. This matches how he describes opening his own Claude Code sessions: he explains that he is not technical, asks Claude to treat him as a product manager who deeply understands the business problem, and asks it to work with him step by step.